On an unreliable build machine, the scored test of a Claude-based knitting-pattern checker dies partway through about once a week. The maintainer's workaround is to delete the output folder and pay for the entire run again.

Two habits make an eval runner crash-safe. First, it writes each result row to disk as soon as that case completes, rather than in one batch at the end, so finished cases survive a crash. Second, resume is idempotent at the (case, rep) key, where rep is the repetition number for a case that runs more than once.

With both in place, a restart skips exactly what is already in `results.jsonl` and runs the rest. It never produces a duplicate row for the same rep whose score came from one call and whose transcript came from another.